Narrowing a claude.ai chat's messages by date, or choosing their direction, happens in the request itself. The Claude Compliance API, whose chat endpoints serve Claude Enterprise organizations only, offers four bound suffixes for this on Get chat messages (`GET /v1/compliance/apps/chats/{chat_id}/messages`): `gt`, `gte`, `lt` and `lte`. They attach to either timestamp, giving parameters such as `created_at.lt` or `updated_at.gte`. Ascending or descending results are requested through the `order` parameter, set to `asc` or `desc`.